**`--max-turns` in the Claude Code Base Action**

`--max-turns` is a Claude CLI flag that limits the number of conversation turns. In the Claude Code Base Action it is added to `claude_args`, the input that forwards flags to the CLI. The README's example sets the limit to 5:

```yaml
- name: Run Claude Code with limited turns
  uses: anthropics/claude-code-base-action@beta
  with:
    prompt: "Your prompt here"
    claude_args: |
      --allowedTools "Bash(git:*),Read,Glob,Grep"
      --max-turns 5
    anthropic_api_key: ${{ secrets.ANTHROPIC_API_KEY }}
```